**Q: I run a small firm with several clients, and my Claude Duet thread is getting crowded. Can I split it up, and would I have to explain my business again in each place?**

Use channels. In Claude Duet (research preview), channels are separate spaces for different topics, and they share the same memory, so a new channel isn't starting from nothing. Some people keep one channel per client. Others keep one per area of the business, such as sales, staffing, and events.

Channels aren't required to get started with Claude Duet. The time to add one is when a topic keeps coming up and you want to keep it apart from your main thread, the ongoing conversation in the Chat tab.